# How to Add a Calendar to the Common Room Plugin

The Common Room plugin, a partner-built plugin in the anthropics/knowledge-work-plugins GitHub repository, gives Claude skills for sales rep workflows. A calendar is entirely optional, but two of the skills use one when it is present.

**Step 1: Confirm that Common Room is connected.** The plugin's `.mcp.json` lists the Common Room MCP (Model Context Protocol) server, `mcp.commonroom.io/mcp`. It is the primary data source for all of the plugin's skills and commands, and it has to be connected and authenticated or the plugin will not function.

**Step 2: Choose a calendar.** In the plugin's files the calendar connector appears as the placeholder `~~calendar`. Google Calendar (via MCP) is the server included for it. Outlook / Microsoft 365 Calendar is listed as another option.

**Step 3: Install and authenticate.** Install a compatible calendar MCP server, then make sure that it is authenticated. The plugin detects the calendar automatically and uses it when it is available.

**Step 4: Run a skill that reads the calendar.** There are two:

- **call-prep** automatically pulls attendee names from upcoming meetings.
- **weekly-prep-brief** fetches all external meetings scheduled in the next 7 days.

**If you skip the calendar.** Both skills handle its absence with a fallback: call-prep and weekly-prep-brief each ask you to supply the meeting details manually instead of reading them from a connected calendar.